**Q: I assumed the idea was to have Claude look at our metrics every hour and judge whether something is anomalous. Is that how the AI-native SDLC playbook does it?**

No. In the monitoring loop from Claude Academy's playbook, detection stays entirely deterministic, with no model involved. A script watches production and invokes Claude when a control band, the range around a metric's normal level, is breached. Claude's work starts after that point, with diagnosis.

The service owner or platform engineer writes the script. It typically computes mean and standard deviation over a rolling window and adds Western Electric or similar rules, so that the bands catch slow drift as well as spikes. It is kept under version control and unit tested.